A landscaper deep in spring work notices a complaint about a missed visit. He plans to deal with it next month, when things slow down, figuring that the wording matters more than the date.

The review-reputation skill in Anthropic's Small Business plugin advises otherwise: respond to negative reviews within a couple of days. Its reasoning is that timing changes how a reply is read. A complaint answered promptly reads as a business paying attention, while the same words a month later read as damage control.

For the landscaper, that means replying in the next day or two. The reply is small, since the skill keeps responses under 60 words. Moving quickly does not remove the approval step: Claude drafts the response, and it is posted only after the owner has read it.